**Q: I'm new to the Claude for Financial Advisors plugin. Does the alts-brief skill only look at private funds, or does it see the rest of the client's money too?**

It looks at the rest as well. Step 2 of alts-brief, the skill in Anthropic's plugin that prepares an alternative-investments brief before a review, pulls the household's liquid book from the portfolio platform: Orion Connect, Addepar or Envestnet. From that platform it gathers total liquid or investable assets, the current cash balance, the target allocation to alternatives (%) from the investment policy statement (IPS) or model, and household assets under management (AUM). These figures let the alternative investments be sized in context, so the advisor sees the alts positions against the whole household rather than in isolation.